Should you switch models or contact support when a Claude Managed Agents (beta) session with async tools can't be created? Read the message. Switching to a supported model is the answer for `does not support async tools`. Support is the route for `is not available for this session`, which appears when Anthropic doesn't offer async tools to you or for that configuration, or no longer offers them. If the session can run without async tools, drop `async_tools` (Java and PHP: `asyncTools`; C# and Go: `AsyncTools`). Both messages share the code `async_tools_unsupported`.